**When the daily bucket check ends without a result**

Removing or altering an IAM role can leave Anthropic's daily check of a customer-owned storage bucket with no outcome. The pass or fail value in `status.healthy` then keeps its earlier reading, and Claude API organization webhooks (beta) may send neither `external_storage.failed` nor `external_storage.recovered` until some check concludes. Review the roles granting Anthropic access if you suspect this. The symptom, visible when you get the bucket from the Admin API with `anthropic-beta: efs-2026-10-01`, is a `status.last_checked_at` that no longer advances.